# Comparison: Two Places for Environment Variables in the Claude Code Base Action

A step that uses `anthropics/claude-code-base-action`, the GitHub Action for running Claude Code in workflows, can contain two things named `env`. They serve different purposes.

| | Step-level `env` block | `env` object inside `settings` |
| --- | --- | --- |
| Purpose | Configures the action | Passes custom variables to Claude Code |
| Format | YAML on the step | JSON within the `settings` input |
| Documented content | `NODE_VERSION` | Names you choose, such as `ENVIRONMENT` or `DATABASE_URL` |

The step-level block is where `NODE_VERSION` is set. It selects the Node.js version, with '18.x', '20.x' and '22.x' as example values. Leaving it out gives '18.x'.

The JSON object is how custom values reach Claude Code. They are available for the duration of the Claude Code session and can refer to GitHub secrets. Because `settings` accepts either inline JSON or a path to a settings JSON file, the `env` object sits in whichever form you provide.

One step can use both:

```yaml
- name: Deploy with custom environment
  uses: anthropics/claude-code-base-action@beta
  env:
    NODE_VERSION: "20.x"
  with:
    prompt: "Deploy the application to the staging environment"
    settings: |
      {
        "env": {
          "ENVIRONMENT": "staging",
          "DATABASE_URL": "${{ secrets.STAGING_DB_URL }}"
        }
      }
    claude_args: '--allowedTools "Bash(git:*),Read,Glob,Grep"'
    anthropic_api_key: ${{ secrets.ANTHROPIC_API_KEY }}
```

The example also shows a third channel that holds arguments rather than variables. Whatever appears in `claude_args`, such as the `--allowedTools` flag above, is handed directly to the Claude CLI as additional arguments.